**Where do I get the token for managing a service account's workspaces in the Claude API?**

There are two routes to the OAuth access token with the `org:admin` scope that these endpoints require. One is to run this command:

```
ant auth login --scope org:admin
```

The other is a workload identity federation (WIF) rule. The requirement is the same across all three service account workspace endpoints: adding a workspace (POST), listing workspaces (GET) and removing a workspace (DELETE), all under `/v1/organizations/service_accounts/{service_account_id}/workspaces`. None of the three accepts an Admin API key. For the federation route, Anthropic's API reference points readers to its guide "Manage WIF with the Admin API".